# Code review: gateway headers and authentication in a Claude Desktop configuration

The change under review sets these managed keys, shown by their flat key names, for a Claude Desktop fleet that sends inference through a gateway:

```json
"inferenceGatewayHeaders": "Name=value",
"otlpHeaders": ["Name: value"],
"inferenceGatewayAuthScheme": "sso"
```

All three lines use forms that Claude Desktop v1.40609.0 (2026-08-27) deprecated, with a cut-off of October 7, 2026, 12:00 PM Pacific Time.

**Line 1, the key name.** `inferenceGatewayHeaders` was replaced by `inferenceCustomHeaders`. Past the cut-off, relying on the old name means that no custom inference headers go out.

**Lines 1 and 2, the value format.** Renaming is not enough. `inferenceCustomHeaders`, `otlpHeaders`, `otlpResourceAttributes` and `bootstrapHeaders` take a JSON object. A `"Name=value,…"` string or a `["Name: value", …]` list is rejected as malformed after the cut-off, and no headers (or resource attributes) are sent.

**Line 3.** Replace `"sso"` with `inferenceCredentialKind: "interactive"`. After the cut-off `"sso"` is reported as invalid. Unless some other credential field says how to sign in, the gateway connection is left without a credential and inference does not start.

Requested revision:

```json
"inferenceCustomHeaders": {"Name": "value"},
"otlpHeaders": {"Name": "value"},
"inferenceCredentialKind": "interactive"
```

**On the author's question about switching the scheme to `"auto"`.** Please don't, because the same release deprecated that value as well. `inferenceGatewayAuthScheme: "auto"` should be written as `"bearer"`, or the key should be dropped, since `bearer` is the default. After the cut-off `"auto"` is reported as invalid and the default takes over.